Hana builds the web app for a cooking school. Chefs need to begin saving a live class when the demonstration starts and end it when the dish is plated, and Hana wants to hear about it if either step goes wrong.

The Zoom Video SDK for Web has one awaited call for each step, both on the recording client that `client.getRecordingClient()` returns: `startCloudRecording()` and `stopCloudRecording()`. In its cloud recording guide, the partner-built Zoom plugin from Anthropic's knowledge-work-plugins repository wraps each call in try/catch, so that a failure is caught and logged:

```javascript
try {
  await recordingClient.startCloudRecording();
  console.log('Recording started');
} catch (error) {
  console.error('Failed to start recording:', error);
}

try {
  await recordingClient.stopCloudRecording();
  console.log('Recording stopped');
} catch (error) {
  console.error('Failed to stop recording:', error);
}
```

Hana attaches the first block to her start control and the second to her stop control.